An interruption partway through a job lasting hours or days need not mean a restart when progress has been saved along the way; the run resumes from where it stopped. Keeping coordination outside the conversation is what, according to Anthropic, holds the plan on course as a task grows to any size. Both properties belong to dynamic workflows, Claude Code's feature for parallel and long-running work.